An agency that migrates old codebases gets paid only for changes that pass the client's tests. Its developer tracks spend per try, which hides how much each delivered change really costs.

Cost per passed attempt is the better yardstick for choosing a Claude Platform configuration here. Anthropic's internal coding benchmark on Claude Managed Agents reported these token costs, excluding session runtime:

| Configuration | Cost per passed attempt |
| --- | --- |
| Claude Opus 5.5 alone, `medium` effort | $6.63 USD |
| With Claude Haiku 5.5 subagents, no added prompt | $4.86 USD |
| With those subagents and a delegation prompt | $4.81 USD |
| Claude Opus 5.5 alone, `low` effort | $2.92 USD |

Both subagent setups ran orchestrator and subagents at `medium`. The `low` setting was cheapest per pass, though it passed 63.0% of attempts against 72.1% at `medium`. The agency should weigh both numbers on its own tasks.